Every move in a tabletop role-playing companion app starts a new call to the Claude API, and every call carries the same enormous description of the game world as standing instructions. The C# developer would like that unchanging text to be reused between calls.

Prompt caching fits, because the system prompt stays identical from request to request. With the Claude C# SDK, the system prompt is passed as a `List<TextBlockParam>`, and the block to cache gets a `CacheControl` value:

```csharp
System = new List<TextBlockParam> {
    new() {
        Text = longSystemPrompt,
        CacheControl = new CacheControlEphemeral(),
    },
},
```

Here `longSystemPrompt` holds the world description. `CacheControlEphemeral` sets `Type = "ephemeral"` automatically, so the developer does not assign it. The collection must be the concrete `List<TextBlockParam>` type, since an array literal won't convert to the type that `System` takes.